**My eval report shows dashes in every metric column. I declared precision, recall and specificity, and each row has `"grade": true`. What broke?**

The bare bool is the cause. In the `/claude-api build-eval` layout for Claude apps, the report adapter takes per-case scores from the `grade` field of `results.jsonl` and from nowhere else. With several metrics declared, a lone bool or number renders as dashes across all the metric columns.

Any eval tracking more than one quality metric must use the dict form of `grade`, keyed by metric id:

```json
{"grade": {"precision": 1.0, "recall": 1.0, "specificity": 0.0}}
```

Have the runner populate every declared id on every case.